After Claude Opus 5.6 completes a 12-week training plan over several requests, a user of a fitness-coaching app types, "Make week four easier." The developer wonders where the final piece of the plan belongs and whether the follow-up needs the token.

In Resumable Messages (beta, header `resumption-2026-10-08`), a `stop_reason` such as `end_turn` closes the turn. Put that last response's `content` into the same `assistant` message that already holds the turn's earlier blocks. Then send the new `user` message with no resumption token. In this Python sketch, `assistant_blocks` is the content list of that one message:

```python
assistant_blocks.extend(response.content)
messages.append({"role": "user", "content": "Make week four easier."})

with client.beta.messages.stream(
    model="claude-opus-5-6",
    max_tokens=32768,
    messages=messages,
    resumption={"type": "enabled"},
    betas=["resumption-2026-10-08"],
) as stream:
    response = stream.get_final_message()
```

There is one rare exception. With `schema_enforcement_failed`, discard the response and run none of its tool calls.